# Describing each tab, including which one is in front

A wedding planner's tool has Claude keep three venue pages open side by side. The Python developer tracks tabs as a list of addresses and wonders what else a tab's description has to hold.

In the browser toolset of Anthropic's Python and TypeScript SDKs (beta), a custom driver returns a state report of its open tabs. A tab entry there carries four fields: `tab_id`, `title`, `url` and `active`. Python builds entries with `BetaBrowserStateTabEntryParam`, imported from `anthropic.types.beta`. Anthropic's example sets `active` by comparing each tab's id with the backend's current tab:

```python
from anthropic.types.beta import BetaBrowserStateTabEntryParam

def _browser_state(self, context: BetaToolsetCallContext) -> BetaBrowserState:
    return BetaBrowserState(
        tabs=[
            BetaBrowserStateTabEntryParam(
                tab_id=tab.id,
                title=tab.title,
                url=tab.url,
                active=tab.id == self.backend.active,
            )
            for tab in self.backend.tabs()
        ],
        state_changes=self.backend.drain_changes(),
    )
```

`self.backend` is your own wrapper around a browser automation library.